**Q: I missed the news. What did Anthropic announce for Cowork on February 24, 2026?**

On February 24, 2026, Anthropic announced a set of enterprise updates to Cowork and to plugins, which it describes as turning Claude into specialized agents for each role and department. Organizations gained private plugin marketplaces for distributing plugins internally. Plugins became easier to build and customize, and admins received more control over marketplaces and over connectors, the links between Claude and the tools a team already uses. The release also added new plugins and connectors across a wider range of job functions. Finally, it introduced Claude working across Excel and PowerPoint, passing context between the two apps, as a research preview.